Attendees of a chess club's online lectures keep asking in chat whether the talk is being taped. Tomás, the volunteer who built the site, had put the status label next to buttons that only the lecturer sees.

The Zoom plugin's recording guide for the Zoom Video SDK for Web (in anthropics/knowledge-work-plugins) advises showing a recording indicator so participants know they are being recorded. Its example `RecordingControls` React component renders one whenever the status is `RecordingStatus.Recording` or `RecordingStatus.Paused`. The label reads "Recording" or "Recording Paused". The condition does not check `isHost`, so hosts and other participants both see it:

```typescript
const isRecording = status === RecordingStatus.Recording;
const isPaused = status === RecordingStatus.Paused;

{(isRecording || isPaused) && (
  <div className={`recording-indicator ${isPaused ? 'paused' : ''}`}>
    <span className="recording-dot" />
    {isPaused ? 'Recording Paused' : 'Recording'}
  </div>
)}
```

Tomás moves his label outside the host-only block.